A consultant setting up software for a wealth management office notices what looks like a security weakness in Claude for Financial Advisors, Anthropic's plugin of ready-to-run workflows for Claude Cowork. Her habit with open repositories is to file a ticket on GitHub where anyone can read it, and she wonders whether that is the right move here.

It is not. The security policy, SECURITY.md, in the GitHub repository anthropics/claude-for-financial-advisors addresses this case directly. The repository is maintained by Anthropic, and the policy asks anyone who finds a security issue in the plugin to "report it responsibly and do not open a public GitHub issue." So the consultant leaves the issue tracker alone and sends her finding through the HackerOne submission form, since the same policy says Anthropic's security program is managed on HackerOne.